`claude plugin validate` was improved in Claude Code 2.1.233 (August 14, 2026) to check a bare `.claude/skills` directory. In such a directory, the command began reporting any SKILL.md file whose frontmatter, the metadata block at the top of the file, failed to parse.

```
claude plugin validate
```